To add a "watch this lot" button, an online auction house needs changes in its bidding interface and in its server, which are separate GitHub projects. The developer planned two agent runs with notes passed between them by hand. A single Claude Managed Agents (beta) session can mount both codebases, because `resources` takes one `github_repository` entry per repository. In PHP:

```php
$resources = [
    [
        'type' => 'github_repository',
        'url' => 'https://github.com/org/frontend',
        'mount_path' => '/workspace/frontend',
        'authorization_token' => 'ghp_your_github_token',
    ],
    [
        'type' => 'github_repository',
        'url' => 'https://github.com/org/backend',
        'mount_path' => '/workspace/backend',
        'authorization_token' => 'ghp_your_github_token',
    ],
];
```

Pass this array as `resources: $resources` to `$client->beta->sessions->create`, along with `agent` and `environmentID`. Each entry states its own `url`, `mount_path` and `authorization_token`, so the token field appears in both entries even when the value is the same.